**Q: If I turn on Owner access for a custom role in Claude Enterprise, those people can do everything our Primary Owner can, correct?**

No. Owner access, the beta setting that Anthropic announced for Claude Enterprise on October 20, 2026, gives a custom role the admin permissions of an Owner. It stops short of the Primary Owner: anything that only the Primary Owner can do is not covered. Members who get Owner access also remain under the rest of their role's limits, so the role still decides which models, connectors, and features they use.